Claude Fable 5.1, Claude Fable 5, Claude Opus 4.8, Claude Sonnet 5, Claude Opus 4.7 and Claude Haiku 4.5 are the six models open to all Amazon Bedrock customers. The list matters because Amazon Bedrock defines access criteria separately for every Claude model. For a model outside these six, the criteria appear in the AWS console under Amazon Bedrock model access.